Replacing an entire clause tells a counterparty "we threw out your drafting," makes them re-read everything and discards the parts that were acceptable. Striking a word, inserting a phrase or restructuring a subclause conveys specific asks and is quicker to read, understand and accept. For these reasons, Anthropic's claude-for-legal `/ip-clause-review` skill treats a redline as a tool of negotiation rather than a rewrite and directs Claude to make the smallest possible edit.